**I'd rather not edit stored messages after truncating a chat. Can I send `"drop_block"` once and move on?**

You can skip the editing, but once isn't enough. After a cut or a summary written by your code, thinking in the remaining turns fails the Claude API's prefix check, which models with preserved thinking (Claude Fable 5.1, for example) use to match thinking to its conversation. Setting `thinking.block_binding.prefix_mismatch_behavior` to `"drop_block"` lets such a request succeed, and it has to be present on every request that includes those turns, along with the `thinking-binding-controls-2026-08-01` beta header.

It doesn't rescue the reasoning. Just as when you strip the blocks yourself, Claude reads those turns without that thinking, and output tokens can increase. On Claude Sonnet 5.5 and Claude Haiku 5.5, `block_binding` works only with `thinking: {"type": "adaptive"}`.